Knowing a pod's namespace and Kubernetes service account is enough to predict how its projected token names it for Claude API Workload Identity Federation (WIF). Join `system:serviceaccount`, the namespace and the account name with colons. Namespace `inference` plus account `inference-worker` gives `system:serviceaccount:inference:inference-worker`, and that string is the token's `sub` claim. The audience chosen on the projection, `https://api.anthropic.com` in this case, appears separately as `aud: ["https://api.anthropic.com"]`.